**Q: I assumed the architecture skill in Anthropic's Engineering plugin was only for picking between technologies, like one message queue versus another. Is that all it covers?**

No, technology choice is only one of four situations that its description names. The `architecture` skill in the Engineering plugin (anthropics/knowledge-work-plugins) says to use it when:

- choosing between technologies, with Kafka vs SQS as its example;
- documenting a design decision along with its trade-offs and consequences;
- reviewing a system design proposal;
- designing a new component from requirements and constraints.

The description sums up the job as creating or evaluating an architecture decision record, or ADR. A colleague's design proposal that needs a review fits the skill as well as a Kafka vs SQS question does.